Halfway through a cached Claude API conversation, a user asks for current information, and the app responds by enabling search. The system cache and the messages cache are both invalidated, which also happens when citations are switched on or off. On a model with preserved thinking the request might get a 400 error as well, because the tools were edited and the thinking blocks after that edit, now invalid, were sent back. Appending a message to change tools prevents the error. The change responsible is adding the web search tool.